For a shell session that has a bearer token and no AWS credentials, the `ant` CLI can still reach Claude on Amazon Bedrock's `bedrock-runtime` endpoint. It reads the token from `AWS_BEARER_TOKEN_BEDROCK`.

```bash
AWS_BEARER_TOKEN_BEDROCK="your-bearer-token" ANTHROPIC_BEDROCK_REGION=us-west-2 \
  ant messages create --model us.anthropic.claude-opus-5-6 --max-tokens 1024 \
  --message '{role: user, content: "Explain DNS in one line."}'
```

An `ant` profile, `ANTHROPIC_API_KEY`, `ANTHROPIC_AUTH_TOKEN`, Workload Identity Federation variables or another cloud platform's settings take precedence over the region, so clear them. Meet the Covered Model data retention requirement before calling Claude Opus 5.6. To call a model numbered 4.6 or lower, pass a request body on stdin with `anthropic_version` as `bedrock-2023-05-31`.